**Any way to read Claude's reasoning behind a click? My computer use logs show actions and no explanation.**

Set `display: "summarized"` on the thinking configuration of the request. The models that support the computer use toolset, `computer_toolset_20260801`, omit thinking text by default, so the reasoning stays hidden until you ask for it.

With that setting you get summarized thinking output, which can help you follow the model's reasoning and identify potential issues. It is useful for computer use in particular because Claude might make mistakes or hallucinate when producing coordinates for an action. Reading the summary alongside a log of each action, its parameters, and its result makes those problems easier to trace.